An IT lead named Victor is moving his eight-person agency to a Claude Team plan and plans to tell everyone that their old AI assistant's knowledge will transfer completely.

He should soften that promise. Claude does offer a memory import, available on Team plans on the web and Claude Desktop, where each person pastes text exported from the previous provider and clicks "Add to memory." However, memory imports are experimental and still in active development, and at this stage Claude may not always successfully incorporate imported memories.

Victor can ask colleagues to check the outcome with the "See what Claude learned about you" button after importing. Anything important that's missing can be added to Claude's memory through Settings > Your Claude, next to Claude's memory.